**What do I approve in Sentry to stop the 403s in the autofix agent's tool results, and can I just approve everything?**

Run `npm run sentry-login` and approve **Inspect Issues & Events** and **Seer**, Sentry's root cause analysis feature. In the Sentry autofix quickstart for Claude Managed Agents, a 403 inside a tool result means the grant lacks the skill or the organization rejects user-bound OAuth tokens. If it persists, see "Known limitations" in the README.

A broader grant can backfire. When the token reports a scope outside `SCOPES` in `src/sentry-login.ts`, the script says Sentry "granted more than this quickstart asked for", stores nothing and leaves the old credential untouched. Read which scope the message names before widening `SCOPES`.